The Amplitude connector for Claude includes seven tools whose names begin with `use_`. They are listed on its Claude marketplace page in this order:

- `use_amp_ai_visibility`
- `use_amp_dashboards`
- `use_amp_experiments`
- `use_amp_flags`
- `use_amp_notebooks`
- `use_amp_skill`
- `use_amplitude_ai_feedback`

Six of these "use" tools start with `use_amp_`, and the last one spells out the name Amplitude in full.